A symmetric, single-Region key that encrypts and decrypts, with key material originating in KMS, is what Claude Platform on AWS needs for CMEK (customer-managed encryption keys). To make one in the AWS KMS console, set key type to Symmetric and key usage to Encrypt and decrypt. Then, under Advanced options, pick KMS as the origin and Single-Region key as the regionality. Give the key an alias such as `anthropic-cmek`. All of these choices are made after going to **Customer managed keys** and clicking **Create key**.